Half of a genealogy research app's saved chats were started on Claude Opus 5, and the developer now continues them on Claude Opus 5.6 through the Claude API. He wants to know which stored thinking is subject to the rule about unchanged history.

That rule is the prefix check, which compares `system`, `tools`, and earlier messages with what preceded a thinking block when it was produced. It runs on the Claude API and some cloud platforms, under two conditions: a model with preserved thinking produced the block, and the request goes to one of those models.

On the Claude API, Claude Opus 5 doesn't run the check, and the check doesn't cover its blocks. Claude Opus 5.6 has preserved thinking, so the blocks it adds are checked whenever they go back to such a model. From its first reply onward, the app should only append.